**Adding members to the unified Claude experience in waves**

Enterprise organizations that use custom roles can bring people into Claude's combined chat and Cowork experience a group at a time. Access follows the role, so admins assign it to the chosen members, and SCIM can sync that membership as each wave is added. The organization-wide setting has to be enabled too. Within the role itself, the step is to open Organization settings > Roles > Capabilities and switch on Chat and Cowork unified.